Noor, an IT administrator, watches Claude Code hand a research task to a helper without any approval dialog appearing. She worries that the helper might now run shell commands unchecked.

The helper is a subagent, spawned by the Agent tool in a separate context window. Launching a subagent doesn't itself prompt for permission. The checks come afterward: Claude Code tests the subagent's own tool calls against Noor's permission rules as it runs.

To limit what the subagent can reach in the first place, she has two options. One is to narrow the `tools` field in the subagent definition, for example by leaving Bash off the list so that the shell tool isn't among its tools. The other is to set deny rules under `permissions.deny` in settings, using the `ToolName(specifier)` format:

```text
Read(~/secrets/**)
```